Result-handling code that checks only for success and error leaves two outcomes of the Claude Message Batches API uncovered, since a batched request can also end up canceled or expired. The Anthropic C# SDK offers one method per outcome on `item.Result`. Canceled requests are picked out by `TryPickCanceled` and expired ones by `TryPickExpired`, next to `TryPickSucceeded` and `TryPickErrored`.

```csharp
if (item.Result.TryPickSucceeded(out var ok)) { /* use ok.Message */ }
else if (item.Result.TryPickErrored(out var failed)) { /* use failed.Error */ }
else { /* left for TryPickCanceled and TryPickExpired */ }
```